With a replacement credential just delivered, a developer on a language-tutoring app is about to type it straight into a command line to get it into Kubernetes. Her app's lesson tools reach Claude through a Claude Enterprise MCP tunnel installed with Helm, and she stores its connect token herself.

The procedure after a leak reads the token silently with `read -rs TOKEN` and pipes it into a new, timestamped Secret:

```bash
(
  printf 'Connect token: '; read -rs TOKEN; echo
  [ -n "$TOKEN" ] && printf %s "$TOKEN" |
    kubectl -n mcp-tunnel create secret generic "tunnel-connect-$(date +%Y%m%d%H%M)" \
      --from-file=connect-token=/dev/stdin
)
```

The token lands under the key `connect-token`, and an empty entry creates nothing. `kubectl` prints the new Secret's name, which she then sets as `tunnel.connectTokenSecret` in `values.yaml`. An install with another install name uses that name in place of `mcp-tunnel`.